Every time a nurse educator joins, Elena, an administrator at a hospital network on Claude Enterprise, waits for them to accept their invitation and then returns later to place them in the right access groups. She often forgets the second step.

The Claude API's beta Create Invite endpoint, `POST /v1/organizations/invites`, can do both at once. Its optional `rbac_group_ids` parameter takes up to 100 IDs of role-based access control (RBAC) groups, and the user is assigned to them when the invite is accepted:

```json
{
  "email": "educator@example.com",
  "role": "user",
  "rbac_group_ids": ["<group id>"]
}
```

Two conditions apply to a non-empty array. The organization must be a Claude Enterprise organization with RBAC groups, and Elena's key must carry the `write:rbac_groups` scope.